**`.type(...)` builder calls in Claude Java SDK v3**

The call `.type(BetaManagedAgentsTextBlock.Type.TEXT)` set a required field that had only one possible value. In v3 of the Claude Java SDK (API version `2026-10-21`), such fields are a `JsonValue` that the builder fills in, so delete the call. Nearly all affected classes are under `com.anthropic.models.beta`: `agents`, `deploymentruns`, `deployments`, `dreams`, `environments`, `memorystores`, `sessions`, `userprofiles`, and `vaults`.

```java
BetaManagedAgentsTextBlock block = BetaManagedAgentsTextBlock.builder()
    .text("Hello Claude!")
    .build();
```